**I'm writing our company style guide and need the full list of approved ways to name Claude.** *The product integrates Claude Managed Agents. How many options are there, and when does each one fit?*

There are three, and each is tied to a situation:

| Wording | When it fits |
| --- | --- |
| "Claude Agent" | Preferred for dropdown menus |
| "Claude" | Within a menu already labeled "Agents" |
| "{YourAgentName} Powered by Claude" | You have an existing agent name |

In the third form, you replace `{YourAgentName}` with your agent's name. These rules apply to partners integrating Claude Managed Agents (beta) when they reference Claude, and referencing it is optional. Your guide should also list the banned names: "Claude Code", "Claude Code Agent", "Claude Cowork" and "Claude Cowork Agent".